Claude Fable 5.2, Claude Fable 5.1 and Claude Fable 5 support threshold compaction on Claude Models on Google Cloud (Google managed) and on Microsoft Foundry (hosted on Anthropic), as do Claude Mythos 5.2, Claude Mythos 5.1 and Claude Mythos 5. Access is through the Messages API, in beta, and lets the API summarize older context once a token threshold is reached. Claude Mythos Preview is absent from both platforms' lists.